The earnings-analysis skill's workflow in anthropics/financial-services lists five common mistakes to avoid when looking for a company's latest earnings. They are: using earnings data from training without searching, assuming that a quarter such as "Q3 2024" is the latest based on expectations, grabbing the first earnings release found without checking its date, not comparing the release date to today's date, and proceeding when the release is 4+ months old.